Dana, a backend developer new to Claude Code, keeps a sticky note of things she wants to do mid-session, such as changing the model, tightening permissions and emptying the context. She assumes she has to memorize a name for each action.

Claude Code commands handle these jobs from inside the session, and the command menu removes most of the memorizing. Commands give a quick way to switch models, manage permissions, clear context or run a workflow. Dana types `/` to see the commands available to her, and she types `/` followed by a few letters to filter the list.

One exception matters when something seems to be missing. Claude Code hides a few commands from the menu until their full name is typed, so browsing or partial filtering will not reveal them.